**One Sentry issue through the autofix quickstart, from webhook to resolution**

The Sentry autofix quickstart in anthropics/claude-quickstarts turns a new Sentry error into a pull request written by a Claude Managed Agents session. Each stage has its own messages.

**Delivery.** Sentry posts a signed webhook. A 401 reply means `SENTRY_CLIENT_SECRET` came from another integration, or a proxy re-serialized the body; the signature is computed over the exact bytes Sentry sent. A reply of `{"ignored": true}` means the event was not `issue` / `created`, or the issue's project slug differs from `SENTRY_PROJECT`.

**Session lookup.** The host deduplicates on the metadata key `sentry_short_id`. It reports "already has a session" or "has ended" when this process is already driving a session for that ID or that session is terminated. Running the issue again takes waiting or archiving, in the Console or from the CLI:

```bash
ant beta:sessions archive --session-id ... < /dev/null
```

When a session exists with no driver because the host restarted or lost its stream, the log says "(picked back up)". The host's `drive()` function has replayed the event log and continued, and nothing needs doing.

**Pull request.** The agent calls the host's `open_pull_request` tool. It gets an error that a commit "would close or resolve an issue" if a commit message puts fix, close or resolve before an issue reference, or before a hyphenated word that Sentry would parse as a short ID, as in `Fix off-by-one`. The agent prompt asks for other verbs, which makes this a slip or an injection. The agent recreates the commits on a new branch; repeats call for reading the Sentry event for injected text.

**After merge.** The issue can stay open, because Sentry resolves it on the next release containing the commit. Creating a release with commits associated, or resolving by hand, closes it.